**Use secret references from your self-hosted agent proxy** is the checkbox to select when you enter a credential as a secret reference for Claude Code sessions behind the self-hosted Agent Proxy. If a host that your sessions call receives the literal text `secret:<id>`, enter the credential again with this checkbox selected. In that text, `<id>` stands for the id of the secret.